Keisha, an HR lead at a housing nonprofit, has twenty minutes at the all-staff meeting to introduce new rules on AI tools. Her first slide is a list of things employees must never do, and a colleague who previewed it said people would stop listening there.

For an AI usage policy drafted with Claude, Claude Academy advises opening a staff presentation with what people can do with AI tools, for example donor communications, grant research and administrative tasks. Restrictions follow afterward and still get covered. Staff then hear the policy as enabling responsible use rather than just limiting behavior. Keisha can ask Claude for training slides and handouts in that order: "Create training slides on our AI policy. Begin with approved uses such as donor communications, grant research and administrative tasks, then cover restrictions."